**Troubleshooting routines in a Claude Tag direct message**

These entries apply to routines in a direct message (DM) with Claude Tag. A routine is a recurring post, such as a morning meeting prep note, that you set up with a single instruction.

**Claude does not answer in the DM.**
A missing @-mention is not the cause, since mentioning Claude is optional in a DM. Two conditions govern access. DMs use a Claude account of your own in the organization, and an Owner can switch direct messages off for everyone. Ask your admin.

**A prep note called an item open, but the attendee had already answered.**
The note was posted in the morning, and the reply may have come afterward. Prep notes cite the thread or email behind an open item. Open that thread or email and check for a newer answer before you raise the point in the meeting.

**You have lost track of what is scheduled.**
Ask Claude to list the routines, and it shows the ones you set up in the DM:

> Which routines do I have in this DM?

**A routine posts at the wrong time or leaves something out.**
Describe the change in a message, and no @-mention is needed:

> Add each attendee's last email to the prep notes.

**A routine is no longer wanted.**
Name it and tell Claude to stop it:

> Stop the Friday recap.

If you are unsure what to call it, request the list first and name the routine from there.